A newsletter tool summarizes articles with the Claude API from a Java worker. When the API sends back an error, the worker sleeps for a fixed period that the developer guessed. She would rather log and use the wait time that the server reports, but a failed call gives her an exception with no response object in hand.

The Anthropic Java SDK exposes the headers on the exception. Each exception for an error response from the API extends `AnthropicServiceException`. She catches that class and calls `headers()`. For example, `e.headers().values("retry-after")` returns that header's values as a list.

```java
try {
    Message message = client.messages().create(params);
} catch (AnthropicServiceException e) {
    System.out.println(e.headers().values("retry-after"));
}
```

`client` is her `AnthropicClient`, and `params` holds the summary request. The class covers error responses; failed requests in general, connection failures included, throw a subclass of `AnthropicException`.